Thinking blocks, the parts of a Claude API response that carry the model's thinking, followed two rules on Claude Fable 5 and Claude Mythos 5 from their launch on June 9, 2026. First, neither model ever returned its raw chain of thought, and `display: "summarized"` yielded readable summaries only. Second, a multi-turn conversation that continued on the same model had to include those blocks in later requests exactly as they were received, with no modification.